Travellers using a packing-list app always name a destination but only sometimes say whether they think in Celsius or Fahrenheit. Its Go developer wants the forecast lookup to insist on the place while leaving the unit optional and limited to those two choices.

Struct tags express this in the Go SDK's beta tool runner, where the schema for a tool is generated from the handler's input struct. The documented `GetWeatherInput` matches the need:

```go
type GetWeatherInput struct {
	Location string `json:"location" jsonschema:"required" jsonschema_description:"The city and state, for example, San Francisco, CA"`
	Unit     string `json:"unit,omitempty" jsonschema:"enum=celsius,enum=fahrenheit,description=Temperature unit"`
}
```

`Location` is the only mandatory field. It is tagged `jsonschema:"required"` and keeps its description in a separate `jsonschema_description` tag. `Unit` has no `required`, carries `omitempty` in its `json` tag, and lists its two `enum` values and its description inside the `jsonschema` tag. A handler passed to `toolrunner.NewBetaToolFromJSONSchema` takes this struct as its input.